Noor meant to trial Claude Tag, Claude working in Slack channels, in one admin channel, and then learned that pairing covers the whole Slack workspace.

After launch, she limits Claude Tag to the pilot channel. Where the steps for doing so say "Respond in all channels," she uses the `Enable Claude Tag in Slack` switch on the Slack page. This differs from the `Enable Claude Tag` switch at the top of the Claude Tag admin page on Enterprise plans, which turns Claude Tag off for the entire organization.

Before relying on the Slack page's switch, Noor reads the text under it. If it says "Off: Claude stops responding in channels," she can't limit Claude Tag this way. She then uses blocked channel patterns, in the Advanced settings, to keep it out of specific channels.